Checking only which subagent got picked is a narrower test than grading a whole task. The Tamberwick Home support-desk example in Anthropic's single-agent-loop-kit contains both kinds. The end-to-end kind is the golden eval, `evals/golden.jsonl`, with nineteen tasks scored on the agent's actions and its words to the customer. The narrower kind, which is also the older of the two, looks at nothing but the subagent choice and is stored as `evals/routing_accuracy.jsonl`.